# Review of a Compliance API rollout plan

A Claude Enterprise team submitted a plan for adopting Anthropic's Compliance API. The reviewer's comments follow.

**Plan: "The API gives us activity events and nothing else."** This understates it. A Claude Enterprise organization can also retrieve users, roles, and groups for every linked organization, each organization's effective settings, and the chats, files, and projects in claude.ai organizations. Sessions are covered too, for Cowork, Claude Code, Claude Science, Claude for Microsoft 365, the Claude add-ins for Google Docs, Google Sheets, and Google Slides, Claude in Chrome, Claude Tag, and the new projects experience.

**Plan: "One read scope will unlock everything."** The smoke test below does pass with any key holding `read:compliance_activities`, and it returns the newest activity event:

```bash
curl --fail-with-body -sS \
  "https://api.anthropic.com/v1/compliance/activities?limit=1" \
  -H "x-api-key: $ANTHROPIC_COMPLIANCE_ACCESS_KEY" \
  -H "anthropic-version: 2026-10-21"
```

Success here says nothing about directory or content access. Those endpoints call for a Compliance Access Key with the scope that applies to them.

**Plan: "Each session worker can send 600 requests per minute."** The figure is a shared total across `/v1/compliance/*` for the parent organization, the top-level container of the tenant. Local session endpoints, which return transcripts from users' machines, are bound by that total alone. Remote session endpoints have an extra request budget layered over it.

**Plan: "The subsidiary's standalone Console organization is part of our tenant."** A Claude Console organization without a parent is outside the Claude Enterprise tenant. It uses Admin API keys, and its 600 requests per minute are counted for that organization separately.